On the free plan of a competitor-tracking product, Claude may browse but not run page scripts, and on the trial plan it may not browse at all. The developer wants one request builder for both.

For the free plan, he disables the member in the browser use toolset's `configs` on the Messages API, which removes it from the tools Claude receives:

```json
{
  "type": "browser_toolset_20260801",
  "configs": { "javascript_exec": { "enabled": false } }
}
```

His handler still needs a branch for that name. If Claude names a disabled member anyway, the application should return an error `tool_result`.

The trial plan needs a different approach. A `configs` that disables every member is rejected, so the builder omits the toolset entry from `tools` altogether. Computer use (`computer_toolset_20260801`) works the same way.